**Which Enterprise Data Controls setting leads to Access Transparency, the key or the review switch?**

Either of them can. On Claude Platform, Enterprise Data Controls lets you do two things on Anthropic-managed storage: use a customer-managed key (one you hold in your own key management service), or turn off Anthropic Human Review. Each option is able to turn on Access Transparency, so a team that brings its own key has a path to it, and so does a team that turns off Anthropic Human Review.

Your organization gets Enterprise Data Controls by accepting the EFS and Enterprise Data Controls terms. EFS stands for Enterprise Frontier Safeguards, which is in beta and comes with the same acceptance.